**Q: New to MCP here. When something fails on my server, who finds out about it, the model or the app?**

That depends on which of MCP's two error channels carries the failure, as the mcp-builder skill's SDK v2 guide in the anthropics/skills repository explains.

A **tool error** is a tool result marked `isError: true`. The model reads it, which is why its text should say how to recover.

A **protocol error** is a JSON-RPC error response. The client application handles it, and the model never sees it.

Tool handlers use the first channel by returning `isError: true` or by throwing. Resource and prompt callbacks lack an `isError` channel and throw `ProtocolError`.